# Pre-Launch Checklist: Workspace and User Profile Setup for the Claude Messages API

Work through these checks before sending traffic to `POST /v1/messages`. Each one corresponds to an HTTP 400 code returned in `error.details.error_code`.

- [ ] **An inference geo is available.** Either the request sets `inference_geo`, or the workspace has a default inference geo that the request can use. With neither, the API returns `inference_geo_required`.

- [ ] **Profile billing names a profile.** A body containing the setting below needs the `anthropic-user-profile-id` header, which identifies the user profile to bill. Without a named profile the result is `user_profile_required`.

```json
{"billing_policy": {"bill_to": "user_profile"}}
```

- [ ] **Access Transparency is approved where it applies.** Anthropic's approval must cover the request's user profile or, when the request has none, the organization. Otherwise expect `access_transparency_not_approved`, which is resolved by an approved profile, a workspace without Access Transparency if the organization has one, or Anthropic support.

- [ ] **The customer-managed encryption key is enabled and reachable,** if the workspace has one. A disabled or revoked key gives `cmek_key_disabled`, fixed by re-enabling it and retrying. A block by the key management service's network access controls gives `cmek_key_network_blocked`, even though the key itself may be healthy.

- [ ] **The key's creator is still a member,** if the API key belongs to the Claude Code workspace. Once that user has left the organization or that workspace, requests return `claude_code_key_creator_not_member`.